Before upgrading a freight-billing system to Java SDK v3, a team lead wants to estimate how many files the change touches. The system uses Claude Managed Agents (beta), and many of its builders set a type from a nested enum that offers a single choice.

With Claude API version `2026-10-21`, Java SDK v3 removes those enums for required fields. `BetaManagedAgentsTextBlock.Type`, whose only member was `TEXT`, is one example. Each such field is now a `JsonValue` that the builder supplies itself, matching how `TextBlockParam` already worked.

Almost every affected field is the `type` of a class under `com.anthropic.models.beta`, so the lead can search for imports from `agents`, `deploymentruns`, `deployments`, `dreams`, `environments`, `memorystores`, `sessions`, `userprofiles`, and `vaults`. Optional fields are excluded from the count. The `type` of `BetaManagedAgentsBashToolConfigParams`, for instance, remains an enum in v3.